After a few runs, a workshop participant named Keiko asks how much detail her incident agent is meant to put in its chat reply. She had expected a full narrative with every step explained. She is working through "Ship Your First Managed Agent", a workshop sample in Anthropic's anthropics/cwc-workshops repository.

The write-up rules in the workshop's `incident-triage-runbook` skill call for brevity. The reply closes with one root-cause line that names a commit SHA or a component and gives one sentence on the mechanism. About the rest, the runbook says: "Everything above that line is evidence. Keep it short; the long version goes in the postmortem doc." The reply therefore has two parts, brief evidence and then the closing line. The detailed account Keiko expected belongs in the postmortem document, which the workshop's fourth part produces as a PDF.